The director of a small youth arts nonprofit has four funding notices open and only one free evening this week. She wants to know what to check first, before she drafts anything.

Anthropic's Small Business plugin, kept in the GitHub repository anthropics/knowledge-work-plugins, includes a skill called grant-rfp-writer. Its go/no-go reference, a guide to deciding whether to bid at all, lists five checks to run before anyone writes a word of a grant or RFP response. They are ordered by how fast they kill a bid:

1. Eligibility
2. Mandatory qualifications
3. Compliance mechanics
4. Capacity to deliver
5. Fit and odds

She starts with eligibility on each notice, since any single miss there ends the bid. Fit and odds comes last and is reached only if everything above it passed.